**Who Does What: AI and Engineers in a COBOL Modernization**

Modernizing a COBOL system once meant armies of consultants mapping workflows for years, at a cost and on a timeline that few would accept. Anthropic's article on COBOL modernization ties that history to the nature of the job, which goes beyond ordinary refactoring. Business logic must be reverse engineered, dependencies that grew over decades must be untangled, and institutional knowledge that survives only in the code must be translated.

Anthropic's approach gives the code analysis to AI and keeps the decisions with people. Its reason is that COBOL engineers bring an understanding of regulatory requirements, business priorities, operational constraints and risk tolerance that AI cannot supply. The split appears in two planning activities.

**Sequencing the roadmap**
- AI suggests a prioritization based on the risks, dependencies and complexity it identified during analysis.
- The team reviews those recommendations and decides which components come first, weighing business value, technical risk and organizational priorities.
- The team also defines the target architecture, the code standards and the integration requirements for modernized components.

**Defining tests, before any code changes**
- AI designs preliminary function tests, which verify that migrated code produces outputs identical to those of the legacy COBOL.
- The team judges whether those tests are sufficient.
- The team picks the business scenarios that subject-matter experts must validate manually.
- The team sets the performance benchmarks that modernized components need to meet.

In both activities AI produces a proposal, either a priority order or a preliminary set of tests, and the engineers decide what is done with it.